**Mobile app restriction: what are the choices, and what does each one block?**

The Mobile app restriction setting, available to Claude organizations on Team and Enterprise plans, has three options:

| Option | Claude for iOS | Claude for Android | Claude for Intune |
|---|---|---|---|
| No restriction | Works | Works | Works |
| Block unmanaged apps | Blocked | Blocked | Works |
| Block all mobile apps | Blocked | Blocked | Blocked |

The only difference between the two block options is Claude for Intune, which keeps working under Block unmanaged apps and stops under Block all mobile apps. Claude for Intune is an iOS app for Enterprise plans and needs to be set up beforehand. Each option governs use of the apps with a work account.